**Q: If we self-host Claude Code cloud sessions, nothing leaves our network anymore, right?**

That's not correct. A Claude Code self-hosted environment (public beta for Team and Enterprise organizations, off by default) moves session execution onto your infrastructure, and the compliance benefit is specific: repository checkouts and build artifacts stay on infrastructure you control. Session content still goes to `api.anthropic.com`. That remains true even if you configure a runner, the process that executes sessions, to send model requests to Amazon Bedrock or Google Cloud's Agent Platform.

Self-hosted environments are also unavailable to organizations with Zero Data Retention enabled or with the HIPAA configuration applied.